Writing `"25.00"` for a twenty-five dollar spend cap on a Claude Managed Agents session gets rejected, because the API counts in whole cents and expects `"2500"`. Fifty cents is written `"50"`. The value must be above 0, have no leading zeros and be sent as a string, which avoids any float rounding. These rules govern `max_list_cost.amount` in the session budget. The companion field `max_list_cost.currency` uses uppercase ISO-4217 and supports `USD` alone.

```json
{"type": "limit", "max_list_cost": {"amount": "50", "currency": "USD"}}
```